**Who is watching the fuel gauge? Context awareness on the Claude API**

Any Claude API client can see how full a conversation is, because each response reports consumption in its `usage` field. Whether the model itself follows that figure is another matter. The ability is called context awareness, and it belongs to Claude Sonnet 4.5 and Claude Haiku 4.5 alone. These two keep track of how much context window is left as a conversation proceeds, which lets them manage a long task, such as translating a book chapter by chapter, against real remaining space and not an estimate.

The information reaches the model through tags that the API writes. The system prompt of each request receives the total window, 200k tokens on both models:

```xml
<budget:token_budget>200000</budget:token_budget>
```

Following every tool call, an update on remaining capacity arrives:

```xml
<system_warning>Token usage: 35000/200000; 165000 remaining</system_warning>
```

Image tokens are part of these figures. Neither tag belongs in your code: there is no parameter to set, and you never author them yourself. The injection also stops at those two models. A request to Claude Opus 4.5, Claude Sonnet 4.6 or any other model carries no such tags.

Availability differs between the pair. On Anthropic-operated platforms Claude Sonnet 4.5 is retired, and Anthropic's model deprecations listing gives its retirement date and recommended replacement. On partner-operated platforms the partner sets the retirement schedule, so whether Claude Sonnet 4.5 can still be called there is a question for that partner.